One dream run in Claude Managed Agents (a research preview feature on the Claude API) repairs three kinds of decay in a memory store: duplicates, contradictions and stale entries. Duplicates are merged. Entries that are outdated or contradicted give way to the latest value. The decay builds up because agents save to the store locally and incrementally while working, and those small writes pile up over many sessions. The repaired version is delivered as a new store.